Messages and Downloads are two capabilities of an MCP App, the interactive UI that a developer's MCP server renders inside a Claude conversation. Messages lets the app send Claude a message, for example when someone clicks a button in the app that asks Claude for a plan. Downloads lets the app save a file to the user's device.